**I keep reading about cache "breakpoints" for Claude. How do I put one on my system prompt with the `anthropic` Rust crate?**

A breakpoint is a `cache_control` marker on a block, used by the Claude API's prompt caching. In the Rust SDK, wrap the prompt in a `TextBlockParam`, call `.cache_control(CacheControl::ephemeral())` on that block, and hand it to the system setter inside an array:

```rust
use anthropic::types::messages::{CacheControl, TextBlockParam};

let system = TextBlockParam::new(long_system_prompt).cache_control(CacheControl::ephemeral());
let message = client.messages().create(params.system([system])).await?;
```

Note the brackets in `params.system([system])`, which pass the marked block as an array element. `long_system_prompt` is your text, `params` is a `MessageCreateParams`, and `client` comes from `Client::from_env()`. Afterwards, `message.usage.cache_read_input_tokens` shows how much was read from the cache.